After pressing Ctrl+C to stop background agents, a Claude Code user may want to pick one of them back up. Version 2.1.326 changed the footer for this situation. For as long as a stopped subagent remains listed, the footer shows the offer `↓ to resume subagent`.